Viktor maintains an onboarding doc for new developers in Claude Docs. A phrase in it points to a repository that has moved, and his habit has been to delete the words, retype them and attach the new address.

There is a shorter path. With the cursor inside a link, Cmd+K on a Mac or Ctrl+K on Windows opens the link's actions. Four are offered: open, copy, edit and remove. Viktor moves the cursor into the linked phrase, presses the shortcut and picks edit, with no retyping needed.

Cmd+K (Ctrl+K) is also the Link shortcut among the text formatting keys in Claude Docs. Having the cursor inside an existing link is the condition that makes it bring up that link's actions.